**All I want is a revenue total per region, but my SQL tool returns every order row. Can Claude avoid reading them all?**

Yes. This is large data processing, one of the main uses of programmatic tool calling on the Claude API. A supported model such as claude-opus-5-6 writes Python that calls your SQL tool from a code execution container. The rows you return are delivered to that running code, and they are not loaded into the context window. The code can filter or aggregate them, for instance by summing revenue per region, before anything reaches the model, which then receives only the final output. To set it up, include the code execution tool at version `code_execution_20260120` or later and add `"allowed_callers": ["code_execution_20260120"]` to the SQL tool.